A tool on a Model Context Protocol (MCP) server can return a pointer to a resource that `resources/list` never shows; schema version 2026-07-28 gives no guarantee that such pointers turn up in that request's results. The pointer names a resource the server is able to read, and it can be part of a tool call result or a prompt. Its `type` value is `"resource_link"`, and its interface is `ResourceLink`.